**My own report by `cost_code` counts only project tags. Would that match the totals that claude.ai shows?**

It may not. In Claude Enterprise, the spend by project or tag page (`https://claude.ai/admin-settings/usage/projects`, under **Organization settings** in claude.ai) shows totals once you group by a tag key, the category such as `cost_code`. Those totals include tags on chats and sessions in addition to tags on projects. Your own systems can get usage and cost by project tag too, and they can include chat and session tags in their reports. If yours leaves those out, it isn't counting the same things as the spend page.